While tidying up, a support agent named Luis deleted "Refund replies", which the company had set up for him in Claude. He restarted the app expecting it to reappear, then asked his administrator, Grace, to send it again.

"Refund replies" is a managed project, listed in the `managedProjects` key of Claude Desktop on third-party platforms (3P), version 20.10192.0 or later. Once a user deletes their copy, the project doesn't come back for that user.

Grace can list an entry with a new `id`:

```json
{
  "managedProjects": [
    {
      "id": "refund-replies-v2",
      "name": "Refund replies",
      "description": "Draft replies to refund requests",
      "instructions": "State the decision in the first sentence."
    }
  ]
}
```

A new `id` makes a new project for everyone, not only for Luis. Colleagues keep their earlier copy even if Grace removes the old entry.